**How to time a proposal for an MCP specification release**

These steps follow SEP-3398 (accepted 2026-10-14), the process that schedules Model Context Protocol (MCP) specification releases. A SEP is an MCP proposal, and a release-bound SEP is one meant to ship in a particular release.

1. **Secure a sponsor.** Every SEP is sponsored either by a Working Group or by the Core Maintainer group.
2. **Develop the proposal at any time.** Work on proposals continues year-round and does not need to wait for a cycle to start.
3. **Follow the planning phase.** At 8 months before release, a roadmap is proposed and feedback is gathered from maintainers and Working Groups.
4. **Expect review once the window opens.** Core Maintainer review opens 6 months before release. Priorities are published at that point and scheduled SEP reviews begin. All SEP types use this window, so no type of proposal has a separate review track.
5. **Reach Final and get merged by soft freeze.** Soft freeze comes 2.5 months before release. Review closes then, and the scope of the release is frozen to SEPs that are both Final and merged. A proposal that has been accepted but is not yet Final and merged does not meet that condition.

If the deadline passes while the work is incomplete, the proposal moves to a later cycle. The release date stays where it was, and it is not extended for unfinished proposals.